**Which Managed Agents feature needed an access request?**

A team that wanted one of the two features Anthropic announced on May 19, 2026 had to check its release stage first. One arrived in research preview, open by request: MCP tunnels, where MCP stands for Model Context Protocol. The other arrived in public beta: self-hosted sandboxes. Both were additions to Claude Managed Agents on the Claude Platform.